**I want to run computer vision on frames from a Zoom Video SDK session on Linux. Is raw video capture only meant for recording, or does it fit my case too?**

It fits your case. The Zoom plugin for Claude, in the partner-built section of Anthropic's knowledge-work-plugins GitHub repository, has a Video SDK skill for Linux that includes an example titled "Raw Video Capture (Linux)". The example names three situations in which you need the video frames themselves: recording/transcoding, computer vision, and streaming to a third party. Recording is therefore only one of the intended uses.

The example describes the pattern as a minimal starting point for frame capture and downstream processing, meaning whatever you do with the frames afterward, such as your vision work.